**`ClaudeSDKClient` (Claude Agent SDK for Python)**

`ClaudeSDKClient` supports bidirectional, interactive conversations with Claude Code. Compared with the `query()` function, it additionally enables two features, and both can be defined as Python functions. Custom tools are functions offered to Claude for it to invoke as needed. Hooks are functions that the Claude Code application, not Claude, invokes at specific points of the agent loop.